Two Ruby services at an online furniture store reach Claude through Amazon Bedrock. The older one uses the `InvokeModel` API, and a new product Q&A service targets the `bedrock-mantle` endpoint. A developer is about to copy the client class and gem list from the old service into the new one.

That copy would be a mismatch, because the Anthropic Ruby SDK has a separate client for each Bedrock path:

| Endpoint | Client | Required gem |
|---|---|---|
| `bedrock-mantle` | `Anthropic::BedrockMantleClient` | `aws-sdk-core` |
| `bedrock-runtime` (`InvokeModel` API) | `Anthropic::BedrockClient` | `aws-sdk-bedrockruntime` |

The older service is right to use `Anthropic::BedrockClient` with the `aws-sdk-bedrockruntime` gem. The new Q&A service should use `Anthropic::BedrockMantleClient` and add `aws-sdk-core` with `bundle add aws-sdk-core`.